When `each tool_use must have a single result` comes back from the Claude Messages API and the older of the two results is a progress update, the remedy is a merge. A progress update is a `tool_result` with `status: "running"` sent after an async call's first result. Two of them in a row, without a response from Claude between them, cause this 400 error. Substitute one block for the pair, put the output of both in it, and give it the `status` of the newer result.